"Cache-cold" describes the cost figures collected during a Claude model × effort walk, where each probe (a cell) pairs one model with one effort level. The prompt cache is per-model, and on the Messages API the top-level effort shapes the rendered prompt, so one cell cannot be counted on to reuse another's cache. Production cost will come in below walk cost by the cache rate. The remedy is to warm each cell or to annotate the readings.